**When Sentry stops accepting the agent's token**

A revoked grant or a lapsed upstream session breaks token refresh for a Sentry triage agent that had been running fine. Anthropic's Sentry triage quickstart says to find the failing step with `mcp-oauth-validate`, archive the credential, and run `./agents/setup.sh` again. A failure on the very first run is different: SSO enforcement or a comparable policy is likely refusing the OAuth token bound to the user, and the organization-issued alternative requires `Sentry-Bearer`, a scheme the Managed Agents vault is unable to send. Both situations surface under one name, `mcp_authentication_failed_error`.